Verification Portal is the name of the site where companies apply to Anthropic programs. For Enterprise Frontier Safeguards (EFS, in beta), it takes applications from organizations on Claude Platform, Claude Platform on AWS, and Claude Models on Google Cloud (Anthropic managed). The portal can accept an application from an organization that can't actually use what it applied for. An applicant should therefore read the program's limits first, for example the rule that an organization with HIPAA readiness turned on can't get EFS.